Get Review Notice is the endpoint in the Claude platform's beta Compliance API that reads one review notice. Review notices are Anthropic's notices to organizations. The request uses GET and carries the notice's identifier, `notice_id`, as the last segment of the path under `/v1/compliance/review/notices`.

```
GET /v1/compliance/review/notices/{notice_id}
```